A café owner's old spreadsheet told her to order 40 cases of cups and 12 bags of beans. It never told her what that would cost, so she had to price each line herself before deciding whether she could afford the order.

The restock skill in Anthropic's Small Business plugin is written to prevent this. It tells Claude, "Do not report units without dollars," and gives the reason: the owner is deciding about cash, not pieces.

In practice, each line of the buy list carries its cost alongside its quantity, and Claude is told to show the total dollars before anything is drafted. The default report also leads with the total committed in dollars. The café owner sees what 40 cases would cost next to the number 40.